The Send Raw Audio example in the Zoom plugin (from Anthropic's knowledge-work-plugins repository) shows how to inject custom audio into a Zoom Video SDK session on Windows. It lists four use cases for the technique:

- a virtual microphone with custom content
- text-to-speech output
- pre-recorded audio playback
- an audio effects/processing pipeline